Noor is a consultant who belongs to two Claude organizations as a member: her own firm's and a client's, both on Enterprise plans. Her teammates keep mentioning new Claude features they read about in emails from Anthropic, but she stopped getting those messages and never unsubscribed. Her firm's Owner confirms that the emails are switched on there.

The likely cause is the client's organization. **Email updates from Anthropic** is an Enterprise setting that each organization turns on or off for its members, covering new features, tips, and occasional offers. If any organization a person belongs to as a member has it off, that person stops receiving these emails, even when another of their organizations has it on.

Noor cannot restart the emails herself while that setting is off. An Owner, a Primary Owner, or a member whose custom role includes Owner access in the client's organization can change it.